**Tailoring a finished nonprofit report to three audiences**

Once Claude has drafted an impact report, a nonprofit may want different readers to see different things first without the organization sounding like three separate authors. Continuing the same conversation solves this. The foundation edition can stress measurable outcomes and cost-effectiveness. Donors can receive one centered on individual stories and community impact, and the board can get strategic insights with operational metrics. All three share a unified voice, and asking Claude for them is the follow-up step of adding stakeholder versions.